**Reviewer's checklist for a household drift analysis**

These checks apply to a "Portfolio Drift Analysis" built from `templates/drift-analysis.md`, which belongs to the portfolio-rebalance-review skill in Anthropic's Claude for Financial Advisors plugin (GitHub: anthropics/claude-for-financial-advisors).

**Header**
- The scope reads either analysis only, per advisor request, or full rebalance prep, with the draft rebalance plan, model mapping and rationale memo following.
- The advisor's name appears only as the advisor gave it.

**Data Note**
- Each system read is listed with its own stated as-of date.
- The household total is reconciled, and any account or asset-class subtotal that fails to tie is identified with the amount.
- The view is marked as with or without fund lookthrough, or "not applicable".
- Where relevant, the note names the saved portfolio the analytics read, gives the value of any position proxied or excluded at the advisor's direction, and explains why any earlier figure was superseded.

**Risk & Scenario Analysis** (its three parts can each be absent)
- Relative risk is the active leg returned by the analytics platform, not the difference between two volatilities.
- The worst stress scenario leads, impacts are shown as a fraction and in currency, and the shocks are described as hypothetical, applied to current holdings and not a forecast.
- The closest model shows name, equity split, risk profile and link as the platform's match, with no judgment that the household's split is right.

**Further reads**
- No line appears that the advisor did not accept, whether thematic / factor exposure, concentration and flagged issues, or wealth projection.
- Findings are credited to the platform, never to Claude.
- Fund-health flags sit on the Fund health line under Current Allocation, marked †.
- Nominal and real percentile bands are labelled a hypothetical range simulated from forward assumptions, neither forecast nor plan result.